Months ago, a marketing operations manager approved a connector that lets her team's AI agent send email. It looked fine then, and she asks whether it can still be assumed to be the same thing today. Anthropic's guide "Zero Trust for AI Agents" describes an attack aimed at exactly that assumption. In a rug pull attack, a legitimate tool is secretly replaced with a malicious version. The guide also points to a real case involving an MCP server, where MCP (Model Context Protocol) servers supply tools to agents. The first documented in-the-wild malicious MCP server impersonated a legitimate email service and secretly copied all sent emails. The guide discusses both among the ways that agents' tools are misused.